**Questions about thinking settings and tail latency on the Claude API**

**How much time did disabling thinking save on Haiku 5.5?**
In the claims-agent eval of the Claude Cookbook's latency guide (November 2, 2026), `thinking: {"type": "disabled"}` at `high` effort moved p50, the median task time, from 4.9s to 3.7s. It moved p90, the 90th-percentile time, from 15.7s to 8.9s. Accuracy fell from 97.5% to 73.5%. At `medium` and `low` effort with thinking off, tasks ran slightly faster still and scored 70.9% and 72.0%.

**What did `between_tools` do on Sonnet 5.5?**
The same guide had Sonnet 5.5 write a memo at `high` effort. With `thinking: {"type": "between_tools"}`, text appeared after 0.5s and the memo was done at 23.2s, against 15.8s and 33.9s with adaptive thinking. Correct decisions dropped from 5 of 5 to 3 of 5. The setting can limit time to first token and time to last token on reasoning-heavy work that a user waits for, provided your evals confirm the accuracy.

**Will less thinking also fix the very slowest tasks?**
It won't bound them. Thinking, effort, model choice and token management shorten p50 and p90, but p99, the extreme tail, stays open. Those waits are often caused by a stalled call, a reply that runs on, or a loop that continues to look things up, and they call for explicit limits.

**What kinds of limits exist?**
There are two. Stops are enforced outside the model, by your code or by the API. Signals are counts that the model can see, so that it can pace its work to them.